You have the ID of a Claude Managed Agents session and want its events as they happen. In PHP, two things go into the call: that ID in first position, and a `requestOptions` array naming a streaming HTTP client as `transporter`. Omit the second and your program waits on a call that never comes back. The beta SDK method that accepts both and opens the SSE (server-sent events) connection is `streamStream()`.

```php
$stream = $client->beta->sessions->events->streamStream(
    $sessionId,
    requestOptions: [
        'transporter' => new GuzzleHttp\Client(['stream' => true]),
    ],
);
```